Revalidata Contracts, according to its Claude marketplace listing, reads a contract and lists each deadline and critical date that it finds. An entry gives the date, what happens if that date is missed, and the passage the date was read from, where one was captured. The passage is therefore not promised for every entry. The listing also warns, "It can miss dates", and says that how often this happens is measured and published at https://revalidata.com/accuracy.